**`originalFile` in the `Write` tool result (TypeScript Agent SDK)**

`originalFile` is a `string | null` field of `FileWriteOutput`, the result of the `Write` tool in the TypeScript Agent SDK. Its value, and that of the diff array `structuredPatch`, depends on the write:

* **New file:** `originalFile` is null and `structuredPatch` is empty.
* **Overwrite:** `originalFile` carries the previous content.
* **Overwrite of content larger than about 10 MB:** Claude Code skips the diff, so `originalFile` is null and `structuredPatch` is empty.

Code that reads `originalFile` therefore has to handle null for overwrites as well as for new files.